Whichever active Claude model you pick, you can get answers that come with pointers to supporting passages in your documents. The same holds across deployment options: Google Cloud (whether Anthropic managed or Google managed), Microsoft Foundry, Amazon Bedrock along with its bedrock-runtime variant, Claude Platform on AWS and the Claude API itself all provide the capability with stable status. The feature in question is citations, and its supported models include older ones such as `claude-opus-4-5-20251101` and `claude-haiku-4-5-20251001`.